After a round of renaming on GitHub, an engineering manager asks which codebases Claude can change and which it can only look at. He also remembers a teammate's personal project being granted once and expects to see it in the answer.

Get Bundle Repositories in the beta Claude Tag API answers the first part:

```
GET /v1/organizations/claude_tag/bundles/{bundle_id}/repositories
```

For one Bundle, it returns the GitHub repositories where Claude has been granted write access or read-only access. Each appears under its current name, so the renamed projects show their new names.

Two kinds of access are absent from the response. Access to repositories belonging to a personal account is not returned, which covers the teammate's project. Access that Claude's GitHub App cannot use at the moment is left out as well. The manager should read the result with both omissions in mind.